Darius maintains release-note instructions that his team gives Claude. He recently renamed the folder and added an extra line of metadata at the top of the file, and he'd like a yes-or-no answer on whether it still conforms.

His folder is a custom skill, and the `skills-ref` reference tool checks the frontmatter of its `SKILL.md` against the Agent Skills specification. The tool isn't preinstalled; it comes from the `agentskills/agentskills` GitHub repository and goes into a Python virtual environment. With that environment active, he runs this from the folder that contains the skill directory:

```bash
skills-ref validate ./my-skill
```

A passing skill prints `Valid skill: ./my-skill`. Otherwise the command lists each problem. Both of his edits are the kind it reports: a `name` that doesn't match the directory, and a frontmatter field the specification doesn't define.